`tres-asset-balance-validation`, a skill in the TRES Finance plugin for Claude Code, computes three fiat figures for each regular token it compares between TRES and DeBank, all from the price on the DeBank token:

```python
price = debank_token['price']  # single source
tres_fiat = tres_amount * price
debank_fiat = debank_amount * price
delta_fiat = abs(tres_amount - debank_amount) * price
```

For tokens underlying DeFi positions the same formulas apply, with the aggregated TRES amount taking the place of `tres_amount`.